**Can tools start before the whole reply has finished?**

*My agent feels slow waiting for each reply to end. Can the Anthropic Python SDK tool runner start tools sooner, and is there a catch?*

By default, `client.beta.messages.tool_runner()` runs a reply's tools after your loop body for that reply ends. Pass both `stream=True` and `run_tools_eagerly=True`, and each tool runs as soon as the model finishes writing its call.

The catch is that a call that ran during streaming can't be taken back. If the reply is then cut short, or you replace the history, the model (`claude-sonnet-5-6` below) never gets the result and may ask for the same call again. Defer calls that aren't safe to run twice with `runner.defer_tool_call()`.

```python
runner = client.beta.messages.tool_runner(
    max_tokens=1024,
    model="claude-sonnet-5-6",
    tools=[list_files, delete_file],  # @beta_tool functions
    messages=[{"role": "user", "content": "Clean up the log files in /tmp/demo."}],
    stream=True,
    run_tools_eagerly=True,
)
```